`Mail.Send` is a permission that the Claude for Outlook add-in does not request, and the add-in never sends mail or invites through its own access. Each draft that Claude writes is placed unsent in Outlook's compose form or appointment form, and the user is the one who clicks Send. Connectors are a separate matter from the add-in's own access. A connector such as Microsoft 365 is able to send mail, messages, or invites, and sending mail through the Microsoft 365 connector needs the user's approval every time.